Making slow tools faster is an application-side latency lever for Claude API agent loops, and it has three parts. Cache the results of lookups that repeat, so the same data is not fetched twice. Add timeouts, so a tool cannot hold the loop indefinitely. Move slow tools off the critical path, the chain of steps that sets the total time, wherever the task allows that.